**Q: Our HR system and our ledger use different cost-center codes. Won't that wreck a headcount reconciliation in Claude Cowork?**

A reference file in the working folder takes care of it. Add your cost-center crosswalk, a table relating one system's codes to the other's, next to the roster export, headcount plan and payroll register. In Claude Academy's example, the file is `cost-center-map.csv` in the folder `FY26-Close / Headcount / March`. The crosswalk handles the cases where the HRIS (the HR system) and the general ledger (GL) use different codes, which matters because the prompt tells Claude to match by cost center and employee ID. Give Claude access to the folder in the Claude desktop app so it can read the map with the other files.